# Troubleshooting: a Claude API user profile doesn't show an active data retention exemption

**Context.** Your customer (an "end customer") applied to Anthropic for zero data retention (ZDR) on Covered Models from an enrollment link that you sent. Anthropic's approval appears on the customer's user profile as the data retention exemption status.

**Symptom.** The status has a value other than `active`, or the response contains no status.

**What to do with traffic meanwhile.** Leave the end customer's requests in your workspace with 30-day retention. Only `active` permits a move to your ZDR workspace.

**Rule out the call itself.** Two mistakes can hide the status:

- Listing user profiles. The list call doesn't include the status; you have to retrieve the one profile by its ID.
- Sending a beta with a name that starts with `user-profiles-`. Some of these drop the status, so remove any such beta and retrieve again.

**Find the cause.** The response doesn't explain the status, so work through these checks in order:

1. Ask the end customer where the application stands: in review, declined, or still approved.
2. Ask whether they linked the user profile to the organization that Anthropic approved.
3. Review your own side. You need a Legacy ZDR arrangement, Anthropic's approval of your company for Enterprise Frontier Safeguards, an admin who can accept the terms, and an organization on the Claude API that creates profiles and links, is set to **Customer use**, and has no HIPAA readiness. Confirm too that you accepted the Platform Zero Data Retention terms and that the profile's `access_type` is `application`.
4. When the end customer is approved and the status still isn't `active`, ask your account team to have Anthropic check the user profile.